**Q: I downloaded an attachment from an EHR and the file has no extension at all, though I know it's a PDF. How does doc-extract figure out what it is?**

By default, the doc-extract skill in Anthropic's Claude for Healthcare plugin takes the format from the file extension. When a file has no useful extension, as with downloaded EHR (electronic health record) attachments, you state the MIME type with `--content-type`:

```bash
bun <this skill dir>/scripts/extract.ts <input-file> --content-type application/pdf
```

One consequence affects which extractor runs. liteparse, the package that doc-extract uses for PDF, DOCX, XLSX and PPTX, refuses extension-less files. Your PDF will therefore go through the `pdftotext` fallback, which depends on poppler being installed.